**Questions administrators ask about organization controls in Claude Code 2.1.337**

All answers describe changes released in Claude Code 2.1.337 on December 4, 2026.

**Does `allowedMcpServers` block the Artifacts server?**
It stopped doing so in this version for Claude Code's own Artifacts server. Two controls continued to block the server: `deniedMcpServers` and the organization's Artifacts setting.

**Can a user supply options for a plugin that we block?**
Three commands were changed to refuse them: `/plugin install`, `claude plugin install --config` and `claude plugin configure`.

**Why did `/background` refuse a user's session?**
The `/background` command and the ← key began to refuse a session that takes `CLAUDE_CODE_OAUTH_TOKEN` from the shell while the user's saved login belongs to a different organization.

**What happens to a computer's managed settings when someone signs in to our Enterprise Admin Console organization?**
Sign-in was changed to keep the computer's managed allow rules and its default mode. The computer's status line and MCP server list were kept as well, unless the console has its own.

**Does Anthropic's service learn about our self-hosted runner's host settings?**
The release had self-hosted runners tell the service in three cases. The first is a host that asks for another model provider. The second is a host that defaults to plan mode or accept edits mode. The third is a host that bans auto mode in managed settings.